A concert venue's seating assistant logs one identifier per Claude call, the one starting with `req_`. The assistant runs on Claude Platform on AWS, and an operations engineer wants to find last night's odd call in the AWS activity records. She is unsure whether the logged value is the right key.

CloudTrail lookups use a different one. Responses on Claude Platform on AWS include two request IDs. The AWS request ID, in the `x-amzn-requestid` header, is the primary ID and is indexed in CloudTrail. The `req_` value is the Anthropic ID from the `request-id` header, which is secondary and belongs in Anthropic support tickets.

To capture the AWS ID, the service reads the header through the SDK's raw-response accessor, the mechanism for reaching response headers. It is `with_raw_response` in Python and `.withResponse()` in TypeScript. Logging both IDs covers both uses.